**How much of the Admin API each kind of organization gets**

The Admin API manages an Anthropic organization rather than sending messages. What it offers depends on where the organization lives, and three environments depart from the Claude Console baseline.

Claude Platform on AWS keeps four endpoint groups: workspaces, external keys for customer-managed encryption (CMEK), telemetry destinations, and usage and cost analytics (beta). Calls pass through Amazon's gateway and are signed with the caller's AWS credentials, and Admin API keys and OAuth tokens are both refused. Absent from this platform are members, workspace members, invites, API keys, rate-limit reports, and the two legacy reports for usage and cost.

Claude Models on Google Cloud (Anthropic managed) also refuses Admin API keys and leaves out most of the endpoints. Workspaces are handled in the Claude Console. For reporting, it has the usage and cost analytics endpoints and the legacy `GET /v1/organizations/usage_report/messages`, but no legacy cost report.

Claude Enterprise (claude.ai) organizations have members, invites, and usage and cost analytics, along with a set of their own: groups and group members (read and write), custom roles (read only), spend limits and the Claude Enterprise Analytics API. Every one of these is called with a scoped key that the primary owner creates in claude.ai, and current SDK releases place them under `client.beta.organization`. An early-access preview also lets some Console organizations manage spend limits with their admin credential.

One task shows the spread. Creating a workspace is an API call on AWS and a Console action on Google Cloud, while inviting a member through the API works on Claude Enterprise and is unavailable on AWS.